Overriding a header that a Server Card fixes takes nothing more than giving a header of the same name on the MCP Inspector CLI command line. The replacement wins, and the variables in the card's version of that header are no longer requested. Headers that the card, a JSON description of a remote MCP server, never mentions go out with the connection too. Both behaviors belong to `--header` in a `--server-card` run.

```bash
mcp-inspector --cli --server-card https://example.com/mcp/server-card \
  --header "X-Api-Key: $API_KEY" --method tools/list
```